**Reviewer's Checklist for Section 9.2 (Sample Size Determination)**

This checklist applies to drafts produced by the clinical-trial-protocol skill in Anthropic's anthropics/healthcare repository.

- **Do the numbers match the calculation file?** The skill's Step 4 instructions have Claude take exact values for Section 9.2 from `waypoints/02_sample_size_calculation.json` and use those results across all of Section 9, Statistical Considerations, which runs to about 600 lines.
- **If the endpoint is binary, are the proportions complete?** The draft should give P1 for the control group, P2 for the treatment group and the absolute difference P2 - P1. The test is chi-square or Fisher's exact, typically with two-sided alpha 0.05 and power 0.80. Allocation is 1:1 or another stated ratio.
- **If it is time-to-event, are the durations stated?** Expected items are the control and treatment medians, the hazard ratio derived from them, the accrual and follow-up periods, the required number of events and the log-rank test.
- **Is dropout handled?** Each arm is inflated by `Adjusted N = N / (1 - dropout rate)`. The rate, typically 15%, cites similar trials and accounts for withdrawals, missing data and participants lost to follow-up.
- **Are the justification and software named?** Similar trials are cited by NCT number. The software examples given are nQuery, PASS, R and SAS PROC POWER.
- **Is the disclaimer present?** It reads: "Sample size calculations are preliminary and subject to biostatistician review and validation prior to study initiation. Final sample size may be adjusted based on updated assumptions or regulatory feedback."